**Comparing old and new models before switching**

Results, cost and latency are the three things to compare before committing a Claude Managed Agents (beta) agent to a new Claude model. The comparison needs two agents running your typical tasks. One is the current agent. The other carries the new model, the settings you picked, the advisor model the agent will consult, and revised prompts. Those revisions cover the system prompt, skills and sent messages, drafted from the new model's prompting guide. That second agent is a copy of the first.